# Decision Guide: Does This Item Belong in CLAUDE.md?

Anthropic's productivity plugin, part of the anthropics/knowledge-work-plugins repository, has a memory-management skill that sorts workplace knowledge between `CLAUDE.md` (the hot cache, consulted first) and `memory/` (full storage). These questions reproduce the placement rules the skill gives Claude.

**Has the user just defined an acronym, term or shorthand?** A phrase such as "X means Y" or "remember this" sends the item to `memory/glossary.md`, which holds the complete list of terms. It earns a second entry in the Quick Glossary of `CLAUDE.md` if it is frequently used.

**Is it a person or a project?** Full storage takes two entries in each case. A person goes in `glossary.md` and `people/{name}.md`, and a project goes in `glossary.md` and `projects/{name}.md`.

**Is it a nickname?** Every nickname is listed in `glossary.md`. It shows up in Key People in `CLAUDE.md` only when the person is among the top 30 contacts.

**Does it describe the company?** Put the full version in `memory/context/company.md`, whose sample covers tools and systems, teams and processes. `CLAUDE.md` gets a quick reference and no more.

**Is an existing term or person now used frequently, or part of active work?** Promote it to `CLAUDE.md`.

**Has an item in `CLAUDE.md` faded?** Demote it, so that it lives solely in `memory/`, if any of these is true:

- The project has been completed.
- The person is no longer a frequent contact.
- The term is rarely used.

According to the skill, moving items in both directions keeps `CLAUDE.md` fresh and relevant.